`is_error: true` on a browser use tool (`browser_toolset_20260801`) result rules out the `browser_state` block, and with it `state_changes`, the list of a call's side effects. The Claude API handles the two kinds of side effect from a failed call differently. A tab that opened during the failure never receives a `tab_opened` entry; it simply shows up in `tabs` on the next successful result. A download event that happened during the failure is still reported as an event, on that next successful result.